`before_id` and `after_id` are the paging parameters for Admin API member and invite lists in a Claude Enterprise organization, and a request may include at most one of them. They go alongside `limit`, which defaults to 20 and has a maximum of 1,000. The IDs to page with come from the `first_id` and `last_id` fields of each response. Paging continues until `has_more` is `false`.